`disallowed_tools` gives the Claude Cookbook scheduled repository reviewer's companion script, `scheduled_review.py`, an independent second layer of protection. The rule blocks the `Read` tool on the service directory, where the env and session files live. The recipe's PreToolUse hook, `deny_reads_outside_repo`, already denies those reads. The Python `review_options` function, which builds the Claude Agent SDK options, sets the rule only when `service_dir` is passed; the notebook's calls leave it unset.

```python
if service_dir is not None:
    options.disallowed_tools = [f"Read(/{service_dir}/**)"]
```